A volunteer with a good-government group is assembling a voter guide. He wants to look at how city agencies are staffed and audited, what residents complain about, and how campaigns are financed. He asks whether a single connection in Claude reaches all of those topics.

Akil — New York City, a plugin that brings New York City public records into Claude, lists these tools for agencies, oversight and campaigns:

```
akil_311_complaints
akil_agency_rules
akil_agency_staffing
akil_audit_history
akil_bp_ulurp_recommendations
akil_campaign_finance
akil_campaign_bundlers
```

Complaints line up with `akil_311_complaints`, staffing with `akil_agency_staffing`, and audits with `akil_audit_history`. For campaign money there are two, `akil_campaign_finance` and `akil_campaign_bundlers`. Akil's access is read-only, and Akil does not make official agency determinations, so the guide shouldn't present its results as an agency's finding.